**Design note: provisioning storage and encryption with the Claude Admin API**

Our provisioning tool for a Claude Console organization touches where data is stored and how it is protected. The Admin API classes those requests as sensitive actions, the ones to send with an access token, so the tool has to recognize each of them. Paths below follow `https://api.anthropic.com/v1/organizations` unless written in full.

**External keys.** `POST /external_keys` creates one and `POST /external_keys/{external_key_id}` changes one.

**External Storage.** `POST /external_storage` creates it, `POST /external_storage/{external_storage_id}` changes it, and `POST /external_storage/{external_storage_id}/activate` activates it.

**Workspaces.** Two fields matter on `POST /workspaces` and `POST /workspaces/{workspace_id}`. Including `external_key_id` sets the workspace's external key. Including `inference_data_privacy` sets its External Storage or human review. Either one makes the request sensitive. Teardown is affected as well: `POST /workspaces/{workspace_id}/archive` is a sensitive action when the workspace has External Storage attached.

**Claude Models on Google Cloud (Google managed).** Encryption keys or buckets are set with `POST /providers/google/projects/{project_number}/data_controls`. To set them for one user profile, the tool sends `POST /v1/user_profiles/{user_profile_id}/providers/google/data_controls`.

The design therefore handles two scope requirements. Every request above uses a token with `org:admin`, apart from the user profile request, whose token needs `user:developer` or `workspace:developer` instead.